Closing Checklist Driver, Integration Runbook and Data Room Watcher cover closing and post-closing work in the `corporate-legal` plugin of Anthropic's Claude for Legal. Closing Checklist Driver (`/corporate-legal:closing-checklist`) tracks every condition, consent, document and filing that blocks close. Integration Runbook (`/corporate-legal:integration-management`) produces a phased post-closing integration plan with consent tracking and weekly status. Data Room Watcher is a scheduled agent that monitors the VDR (virtual data room) for new uploads and posts closing checklist status on schedule. Each output is a draft for attorney review.